**The prismarine-viewer y<0 bug in Agent Battle**

The prismarine-viewer y<0 bug is what Agent Battle's `cwc-fix` command (anthropics/cwc-workshops) names as the cause when the viewer at `:8088/view` is blank blue. The fix runs `patch-viewer.cjs` inside the `bot` directory and then restarts the stack:

```bash
(cd bot && node patch-viewer.cjs) && ./setup.sh --restart
```

Afterwards the browser needs a hard refresh, with Cmd-Shift-R or Ctrl-Shift-R.